Four tools, two whose names begin with `generate_` and two with `get_`, make up a Claude marketplace connector for tax-aware portfolio transition scenarios. The first pair is `generate_proposal` and `generate_proposal_pdf`, and the second pair is `get_proposal_results` and `get_proposal_status`. Existing 55ip clients, the only users for whom the capability is offered, find these tools in the connector named J.P. Morgan Asset Management (55ip).